**Q: I assumed the Claude Security plugin's config audit decides what's in scope by looking for options with security-sounding names. Is that how it works?**

A: No. In the configuration interaction audit, stage 3 of the attack-surface-analysis skill in the Claude Security plugin for Claude Code, scope comes from an inventory of security mechanisms and their enforcement points. An enforcement point is a code location where a security check actually executes. That inventory defines "security-relevant feature" for the whole audit. The audit's instructions put it this way: "a feature is in scope because its enforcement point is, not because an option's name sounds like security."